The Claude desktop app on Linux (beta) checks the requirements for Cowork, its part for longer agentic work, a single time at launch. Changes made while the app is running aren't picked up by that check. After installing packages such as QEMU, the app has to be restarted. After joining the `kvm` group, the user has to log out and log back in.